**Could someone show me a curl command for enabling a federation rule on a workspace? I'm new to this.**

This request calls the Claude API's Add Federation Rule Workspace endpoint, which enables a workload identity federation rule for a workspace:

```bash
curl https://api.anthropic.com/v1/organizations/federation_rules/$FEDERATION_RULE_ID/workspaces \
    -H 'Content-Type: application/json' \
    -H 'anthropic-version: 2026-10-21' \
    -H "Authorization: Bearer $ANTHROPIC_API_KEY" \
    -d '{
          "workspace_id": "wrkspc_01AbCdEfGhJkLmNpQrStUvWx"
        }'
```

Set `FEDERATION_RULE_ID` to your rule's ID and replace the `workspace_id` value with your workspace's tagged ID. Be careful with the variable named `ANTHROPIC_API_KEY`: despite its name, it must hold an OAuth access token with the `org:admin` scope, because Admin API keys are not accepted. You can get that token from `ant auth login --scope org:admin` or from a workload identity federation rule.